A weather news service uses two models: `claude-haiku-5-5` for short regional blurbs and `claude-opus-5-6` for long seasonal outlooks. It reaches Claude through Claude Models on Google Cloud (Anthropic managed). The developer wants to move both non-urgent jobs into cheaper background processing and wonders whether that forces a change of model or platform.

Neither change is needed. The Message Batches API, which processes Messages requests asynchronously at 50 percent lower cost, is supported by all active Claude models, including those two and others such as `claude-sonnet-5-6` and `claude-fable-5-2`. The feature is stable on three platforms: the Claude API, Claude Platform on AWS, and Claude Models on Google Cloud (Anthropic managed). The service can keep its model choices and submit the blurbs and outlooks as batch requests on its current platform.